**Claude Sonnet 4.6 has been our default for ages. Surely it does adaptive thinking on Azure-hosted Foundry like the other Sonnets?**

Claude Sonnet 4.6 is the exception: it's absent from the adaptive thinking list for Microsoft Foundry (hosted on Azure). That platform supports adaptive thinking, where Claude determines for each request whether and how long to think, through the Messages API on Claude Sonnet 5.6, Claude Sonnet 5.5, Claude Sonnet 5, and Claude Haiku 5.5.

You can move to one of those three Sonnet models or to Claude Haiku 5.5 and stay on Azure hosting. To keep Claude Sonnet 4.6, use Microsoft Foundry (hosted on Anthropic), which lists it for adaptive thinking through the Messages API.